**I assumed the Synthflow plugin for Claude was read-only, good for looking at calls and nothing more. Is that right?**

No, it does more than read. According to its marketplace listing, the Synthflow plugin lets you create and configure voice assistants on the Synthflow AI voice-agent platform directly from Claude. You can also manage phone numbers, calls, knowledge bases and actions, and you can run agent simulations. All of this goes through Synthflow's hosted MCP server. Reviewing past calls is one of the uses, but building and configuring assistants is covered too.